**Q: Why does adding a second folder to my Claude Code session ask whether I trust it? And why won't `claude --bg` take that folder at all?**

Both behaviors came with Claude Code 2.1.326 (November 16, 2026). In local terminal sessions, the `--add-dir` flag and the `/add-dir` command were changed to show the trust prompt for a folder that you have not trusted yet.

`claude --bg` treats the same situation more strictly: it refuses a folder that is not yet trusted. The change concerns only folders you haven't trusted, so the prompt and the refusal both mean that Claude Code has no trust decision from you for that folder.